An empty file is open, and a bakery's part-time programmer wants Claude to add sourdough classes to the shop calendar. The instinct is to paste the API key on line one and work out the imports later.

A tool-using program with the Claude Python SDK starts with three statements:

```python
import json

import anthropic

client = anthropic.Anthropic()
```

The constructor takes no key here because the client reads `ANTHROPIC_API_KEY` from the environment, so the variable should be set before the script runs. The `json` import matters later. After the bakery's function creates the class, its return value is serialized into the `content` of a `tool_result` block, which carries the tool's output back to Claude:

```python
{"type": "tool_result", "tool_use_id": tool_use.id, "content": json.dumps(result)}
```

In that line, `tool_use` is the block in which Claude requested the call, and `result` is the function's returned dictionary.